**Q: I'm new to this. Which tools in Meridian Connector for QuickBooks have to do with files, like when I want a receipt on a transaction?**

Four of the listed tools in Meridian Connector for QuickBooks concern attachments and uploads. Two of them have upload in the name: `create_attachment_upload` and `create_payload_upload`. The other two are `get_attachment` and `delete_attachment`. For background, Meridian Connector for QuickBooks is a plugin on the Claude marketplace that lets users make changes to QuickBooks Online from within Claude, and its listing names uploading receipts and supporting files, and attaching them to QuickBooks transactions, as one of the things it can do.